# Glossary for reading Claude Managed Agents code and logs

Claude Managed Agents is Anthropic's beta feature for building autonomous agents. The terms below come up whenever you work with it and are listed alphabetically.

**Agent.** The bundle that defines what the assistant is and what it can use. It holds five things: the model, the system prompt, tools, MCP servers, and skills. An agent says nothing about where work executes, because that belongs to the environment.

**Beta header.** The identifier attached to this beta feature: `managed-agents-2026-04-01`.

**Cloud sandbox.** One of two kinds of environment. Anthropic manages it.

**Environment.** The configuration that decides where sessions run. It is either an Anthropic-managed cloud sandbox or a self-hosted sandbox.

**Event.** A message that travels between your application and the agent. User turns, tool results and status updates are all events.

**MCP server.** A component of the agent definition, alongside tools and skills. Look for it on the agent, not on the environment.

**Self-hosted sandbox.** The second kind of environment. It runs on your own infrastructure, so it is the option to configure when sessions should execute on machines you operate.

**Session.** A single live instance of an agent, placed inside an environment. It carries out one specific task and generates outputs.

**Skill.** Another part of the agent, in the same group as the model, system prompt, tools and MCP servers.

The entries fit together in one sentence: a session is an agent running in an environment, and your application talks to it through events. When a setting seems hard to place, ask whether it changes what the agent has (agent) or where the session executes (environment).